**What exactly is Remesh? I saw it in the Claude marketplace and can't tell if it's a survey tool or something else.**

Remesh describes itself as a research platform for structured conversations with hundreds of real participants at once. Polls are part of it, but they sit alongside open-ended responses, where participants answer in their own words, and rankings. The platform also supports audience segmentation, meaning that participants can be divided into groups. The Claude marketplace listing sums the product up as "Research conversations with real people at scale." What appears in the marketplace is the Remesh connector, which links a Remesh workspace to Claude so that these conversations can be designed, launched and analyzed from there.